A developer building a recipe-planning app has an agent revise weekly meal plans until they pass a checklist. While sketching the app's storage design, she asks what happens to the record of each run once a plan is finished, and whether it goes away without action from her.

It stays. She is using outcomes in Claude Managed Agents (beta), where a session works toward a defined result and is graded against a rubric. Sessions are stateful resources, and their transcripts persist until you delete them. If she wants an old run's transcript gone, deleting it is a step for her to take.

The feature's data retention status is as follows. Managed Agents outcomes are not eligible for Zero Data Retention (ZDR). There is one exception: self-hosted Managed Agents under Legacy ZDR. Outside that arrangement, she should plan on outcome sessions being ineligible for ZDR.